A litigation paralegal has a list of open matters and can think of five ways to graph it: by severity, by type, by date, by office and by attorney. She is inclined to include all five so that nobody feels something is missing.

The Claude for Legal dashboard template, in Anthropic's claude-for-legal GitHub repository, sets a firm limit. A dashboard gets one or two charts and never more than two. The reasoning is stated plainly: "A dashboard with five charts is a report, and reports are harder to read than the table."

To choose, the template says to pick the chart that shows the shape of the data. The paralegal should select the one view that does that best and add a second at most. The sortable, filterable table below the charts carries the detail.